Every month, the marketing coordinator at a language school sees the same pattern. The ad budget runs out early or sits unspent, and too much of it goes to campaigns that bring in no enrolments.

Adspirer Search Ads, listed as a plugin on the Claude marketplace, claims three functions that speak to this problem. According to its listing, it manages bids and bid strategies, meaning the amounts offered for ad placements and the approach used to set them. It "paces spend so budgets land where you want them," which concerns the early or late spending. It also "shifts money toward what's converting," moving budget to the ads that produce the desired action, such as a sign-up. These functions apply to search advertising on Google Ads and Microsoft Advertising (Bing Ads), with the coordinator setting the strategy and approving the moves.